**Q: Can I launch the Claude Code process ahead of time, before I know which folder the user will open? I'm building on the Claude Agent SDK for TypeScript.**

Version 0.3.282 added a pair of APIs for that, `prewarm()` and `SpareProcess.claim()`. Together they start a Claude Code process before its session is known and bind it to a folder and its per-session options later. They were released as alpha. A later change also applies: version 0.3.349 made `prewarm()`, along with `query()` and `startup()`, copy the options that a session is sent, such as `mcpServers`, `agents`, settings and tool lists, so later changes to those objects are not sent.